Before writing any HCL, the lead developer at a solar panel installer sorts sticky notes on a wall: a quoting agent, its memory, two workspaces and a login rule for the build pipeline. She wants to know how those notes map onto Terraform.

The official Anthropic Terraform provider (`anthropics/anthropic`, in beta, so breaking changes are expected) sorts its resource types into three kinds:

- **Managed Agents**, such as `anthropic_beta_agent` and `anthropic_beta_memory_store`.
- **Managed Agents on Amazon Bedrock**, such as `anthropic_beta_bedrock_agent`.
- **Organization**, such as `anthropic_workspace` and `anthropic_federation_rule`.

On the Claude API, her agent and memory notes fall in the first kind and need a credential that acts in one workspace. The workspace and login notes fall in the third and need an organization-level credential. The remaining resource types, along with the data sources, are listed on the Terraform Registry.